A run's lifetime in Claude Managed Agents (beta) dynamic workflows defaults to 24 hours, and the agent can set a shorter one. A developer asks for that through the agent's system prompt:

```text
Give the run a one-hour time limit.
```

The value should meet two conditions. It stays under 24 hours, and it is a few times longer than the work ought to take. A batch of source checks expected to need about half an hour, for instance, fits a limit of two hours.